**Who looks at Safety Cases once a workspace uses our own EFS bucket, and does it matter whether we set it up by Console or API?**

Your own team reviews them. Enterprise Frontier Safeguards (EFS, in beta) needs Anthropic Human Review off, and the two setup routes turn it off differently.

In the Claude Console, saving the workspace with your customer-owned bucket selected turns Anthropic Human Review off, which can take up to 2 hours. In the Admin API, attaching the bucket doesn't turn it off. You have to set `inference_data_privacy.human_review` to type `disabled` yourself, and you can do it in the same workspace update that attaches the bucket:

```python
"human_review": {"type": "disabled"}
```